**Asking for a number within a range**

A teacher's grading server asks for a pass mark as free text, then converts the answer by hand and checks that it lies between 0 and 100. Sofia, who inherited the code, would like to declare the field as numeric.

The Model Context Protocol (MCP), specification 2026-07-28, offers `NumberSchema` for properties in a form-mode `elicitation/create` request, which a server uses to collect non-sensitive input through a form in the client. Its `type` is required and is either `"number"` or `"integer"`. Everything else is optional: `title`, `description`, `minimum`, `maximum` and `default`.

```json
{
  "type": "number",
  "title": "Display Name",
  "description": "Description text",
  "minimum": 0,
  "maximum": 100,
  "default": 50
}
```

This declares a range of 0 to 100 with 50 as the default. If pass marks are always whole numbers, Sofia writes `"integer"` as the `type` instead.